**Heartbeats and clocks: what a long-lived event stream means for Claude Managed Agents clients**

A client can learn about a Managed Agents session by polling a paginated event list, by receiving webhooks about state transitions, or by streaming. This passage concerns streaming, the real-time option, served as Server-Sent Events (SSE) at `GET /v1/sessions/{id}/events/stream`.

The stream is meant to stay open for a long time. To keep the connection alive, the server sends periodic heartbeats. A client therefore keeps receiving bytes even when no new event has arrived.

Those bytes matter to anyone calling the API from Python with raw HTTP. The read timeouts in `requests` and `httpx` apply per chunk and start over whenever a byte arrives. A setting such as `timeout=(5, 60)` or `httpx.Timeout(120)` limits silence, and heartbeats interrupt the silence. A stuck chunked-encoding body or a faulty proxy that leaks data slowly has the same effect, and the call can stay blocked indefinitely.

Total elapsed time has to be limited separately, because neither library has a wall-clock timeout built in. A custom poll loop tracks `time.monotonic()` and cancels a request that overruns. In async code, with `http` as a configured `httpx.AsyncClient` and `url` as the paginated events URL:

```python
deadline = time.monotonic() + 30
response = await asyncio.wait_for(
    http.get(url), timeout=deadline - time.monotonic()
)
```

A watchdog thread is another way to do the cancelling.

The stream also carries two event types that appear nowhere else. `event_start` and `event_delta` are live previews, and each holds only the `id` of the event it previews. Persisted events are the ones that always have `id`, `type` and `processed_at`.